**Stress-testing a portfolio through Claude's Databricks connectors**

Scenario analysis shows how Claude can alternate between two Databricks components. Genie is the natural language interface that converts questions into SQL queries. Unity Catalog (UC) functions are custom Python or SQL functions created by the organization. Suppose a private equity firm with both connected asks Claude: "If we see a 15-25% EBITDA decline across the portfolio, which companies risk covenant breaches? What actions should we take?"

Claude might begin with Genie, identifying the portfolio companies that carry debt and concentrating on those with leverage above 4x. For each highly leveraged company, it might then establish a baseline by calling `calculate_normalized_ebitda()`, the firm's function that removes one-time costs and normalizes owner compensation. The firm's `estimate_debt_capacity()` function would run next for each company, under declines of 15%, 20% and 25%. A final Genie query over historical financials would identify companies whose working capital trends are deteriorating. The response might be a breach risk analysis arranged by company and by scenario.

Both functions belong to the example firm, and they illustrate a general recommendation. Custom functions keep calculations consistent, so an organization using Claude with Databricks should consider adding UC functions for its standardized metrics.

Permissions limit what such an analysis can cover. When a user signs in with their own Databricks account, the only data Claude can reach is data that the user can reach.